**What network policies can a cloud environment have in Anthropic's Terraform provider, and what happens if I leave the block out of a later update?**

In the `anthropic_beta_environment` resource of the Anthropic Terraform provider, the network configuration policy lives at `config.cloud.networking`. It offers two optional policy types, `limited` and `unrestricted`. The `limited` type has three optional settings: `allowed_hosts`, `allow_mcp_servers` and `allow_package_managers`. The `unrestricted` type has no nested attributes.

```terraform
networking = {
  limited = {
    allowed_hosts = ["api.example.com"]
  }
}
```

If you omit `networking` on update, the existing value is preserved. An environment that already has a policy keeps it when the attribute is left out, so to change the policy you write the new value in the configuration.